Seven tools handle carts and checkouts when a user shops through Claude. Three have names ending in `_cart`, namely `create_cart`, `get_cart` and `update_cart`. The other four end in `_checkout`, and they are `create_checkout`, `get_checkout`, `update_checkout` and `complete_checkout`. All seven belong to the Shop plugin, whose Claude marketplace listing names them among its tools.